**Q: A customer-built custom tool might happen to share its name with an Anthropic server tool we already offer in the conversation. What happens when we define it in a message?**

The request fails. On the Claude Messages API with the `inline-tools-2026-09-15` beta header, a `tool_definition` (a full tool carried in a `tool_addition` block) can't claim a name that belongs to a different type of tool. The response is a 400 error with `error.details.error_code` set to `tool_name_conflict`. Give the custom tool a name that isn't taken.

Reusing a name isn't always a conflict. A newer version of the same tool isn't treated as a different type, so you can send it under the existing name, and it replaces the earlier definition from that point in the conversation onward.